Every method and path listed in the Zoom plugin's Auto Dialer reference for Claude was generated from the official Zoom API Hub `paths` object. Anyone who wants to compare the list with the original can open the canonical OpenAPI JSON, which is at https://developers.zoom.us/api-hub/auto-dialer/methods/endpoints.json. The listed paths, such as `/dialer/call-lists`, sit under `https://api.zoom.us/v2`, the base URL of the Zoom Auto Dialer API.